Hana is building a new reporting feature with database, backend and interface parts. She has been acting as project manager for several Claude Code sessions, cutting up the work herself and copying updates from one window to another.

An agent team lets Claude do that coordination. It is a group of Claude Code sessions managed by a lead, in which teammates message each other directly and, when they have the Task tools, share a task list. The feature is experimental and disabled by default, so Hana has to turn it on first.

Orchestrating a team has three parts: setting up a lead and teammates, assigning tasks, and reviewing their work. Agent teams don't isolate teammates in worktrees (separate git checkouts), so Hana partitions the feature so that each teammate owns a different set of files.